An operations lead, Samira, asks Claude one sweeping question: gather every supplier email from the spring, match them to calendar meetings, and pull the related files. She expects a single lookup and wonders why Claude takes several steps, and whether there is a ceiling on how much it can fetch.

She is using Claude's Google Workspace connectors for Gmail, Google Calendar, and Google Drive, and two current limitations explain what she sees. Complex queries may require multiple API calls, meaning several separate requests to Google's services in order to answer one question. Rate limits, which cap how many requests can be made, also apply, and they follow Google's API quotas. A broad request like Samira's may therefore take several calls, all subject to those Google limits.